Three tool requests in one Claude Fable 5.1 response call for three answers, bundled into one user message. A failed request, such as a read of a missing file, is answered too: its `content` holds an error text and it carries `"is_error": True`. In the Python lines below, `block` is a `tool_use` block and `FILES` maps file paths to their contents. Each answer is a `tool_result` block matched to its request through `"tool_use_id": block.id`.

```python
# success
{"type": "tool_result", "tool_use_id": block.id, "content": FILES[path]}

# failure
{
    "type": "tool_result",
    "tool_use_id": block.id,
    "content": f"File not found: {path}",
    "is_error": True,
}
```